**When the name you want for a custom skill is taken**

If you are testing and want a clean slate, remove the older skill with `client.skills.delete(skill_id)` in the Anthropic Python SDK, knowing that its versions are removed with it. To leave the older skill in place, add a timestamp or version number to the new skill's name. A third route is to add a new version to the skill that already exists. These are the ways the Claude Cookbook's October 15, 2025 tutorial resolves a duplicate display title, the `display_name` that two custom skills cannot share.

```python
# A different title, with a version number added
skill = client.skills.create(display_name="My Skill v2", files=files_from_dir("path/to/skill"))
```